**I'm on a Claude subscription and never touched any cache settings. Does everything in Claude Code get the one-hour prompt cache?**

Not everything. When you haven't chosen a TTL (time to live, the idle gap a cached prefix survives), Claude Code requests one hour only on a Claude subscription, and only while you're within your plan's included usage. Even then, the hour goes to two kinds of request: the main conversation (interactive turns, `-p` runs, Agent SDK turns, and their inline helpers) and a small set of helper requests that Anthropic controls server-side.

Other requests made outside the main conversation, such as subagents and compaction, use the five-minute TTL by default. So your own turns can stay cached through a longer break while a subagent's cache expires sooner.